**`BetaManagedAgentsEventParams`**

`BetaManagedAgentsEventParams` is the union type, in the beta Claude Managed Agents API, for event parameters that can be sent to a session. It has seven members. Three of them cover a user message, a user interrupt and a user tool confirmation, and the definition lists four further members after those.

```
BetaManagedAgentsEventParams =
  BetaManagedAgentsUserMessageEventParams
  or BetaManagedAgentsUserInterruptEventParams
  or BetaManagedAgentsUserToolConfirmationEventParams
  or 4 more
```